**Q: Honest question: `curl` already reaches every Claude API endpoint, so what would a dedicated CLI buy me?**

Mostly it removes the manual work around each request. `ant`, Anthropic's command-line tool, exposes every Claude API resource as a shell subcommand. With `curl` you write the JSON body by hand. With `ant` the body is built from typed flags, or from YAML that you supply on stdin.

Beta features are the second saving. Subcommands that carry the `beta:` prefix set the right `anthropic-beta` header automatically, so you don't add that header yourself. Beyond those two, `ant` paginates list endpoints for you, inlines files with `@path`, and extracts response fields with `--transform`.